**Two green lights for executing a Managed Agents custom tool**

A handler for custom tools in Claude Managed Agents has exactly two reasons to execute a call. Either the call came already allowed, or it came needing approval and your client granted it. Anything denied stays untouched: the code doesn't run, and no `user.custom_tool_result` goes back for it. The handler learns which case applies from `evaluated_permission`, where `allow` means go ahead and `ask` means answer with a `user.tool_confirmation` and proceed only on approval.